**Q: I already know my field reasonably well. Beyond "list jobs for my major," what's worth asking an AI to research?**

The information-gathering stage of Claude Academy's "AI in career planning" lesson, in the AI Fluency for Students course, suggests five topics to take to Claude or another AI:

1. Careers that use skills similar to your major's, but in different ways.
2. Roles emerging in your field of interest over the next 5-10 years.
3. Real salary progressions and job market demand in your target locations.
4. The day-to-day realities of the roles you're considering.
5. The multiple paths people have taken to reach positions that interest you.

The AI's job here is to help you research; deciding what the findings mean for you remains your part.